A small logistics startup needs a second workspace on Claude Platform on AWS for testing its route-summary feature. The founder assumes this requires writing a script and puts it off for days.

A script is only one of three routes. Workspaces on Claude Platform on AWS can be created, updated or archived through the Admin API, in the AWS Console, or in the Claude Console. The Claude Console route requires the Admin role, and opening that console at all requires the `aws-external-anthropic:AssumeConsole` IAM action.

For a one-off test workspace, the founder can create it by hand in the AWS Console, or in the Claude Console if he has the Admin role, and archive it the same way afterward. If the startup later automates the task through the Admin API, an IAM policy can grant its automation role `CreateWorkspace`, `GetWorkspace`, `ListWorkspaces`, `UpdateWorkspace` and `ArchiveWorkspace` on `Resource: "*"`.